**Code review question: a colleague's nightly Rust job awaits an Anthropic SDK `list()` call and treats the result as the complete set. Is that correct?**

It is a bug as soon as the results span more than one page. In the beta Anthropic Rust SDK, awaiting a `list()` call returns a single page, so the job would skip everything beyond it.

Ask for two changes. Where the code has `.await` on the `list()` call, put `.auto_pager()` in its place. Then loop on `try_next().await?` to consume the results. With that arrangement the SDK fetches all the pages itself. A plain `.await` on `list()` remains suitable when one page is really all that the code needs.